**`Ctrl+O` and `/focus`**

`Ctrl+O` was narrowed in Claude Code 2.1.110, released April 15, 2026, so that it toggled between the normal transcript and the verbose transcript only. Focus view was split off from that shortcut and given its own toggle, a new slash command:

```
/focus
```

After the change, the keyboard shortcut handled transcript detail and the command handled focus view.